**Q: Code review checklist, please: a teammate wrote our Claude API skill eval runner in our backend language instead of using the JavaScript scaffold. Which behaviours must carry over?**

A runner written in the project's own language keeps six properties of `runner-scaffold.mjs`:

1. The `--variant`, `--model` and `--reps` flags.
2. Rep-aware filenames (as in `traces/<id>_rep<k>.json`) with resume.
3. Backoff.
4. A per-case wall-clock ceiling.
5. A failure sidecar.
6. The harness-integrity gate, a sha over the runner file plus `_state.json.harness_paths` that blocks the run on a mismatch until the user re-approves.

Writing files in the right shape is a separate requirement. Confirm that too: `results.jsonl`, the trace files and `errors.jsonl` go into `baseline` or `v<N>` directories.